**Inspecting and deleting subagent transcripts (Python Agent SDK 0.1.60)**

Deleting a session in the Claude Agent SDK for Python became a cascading operation in version 0.1.60. The directory of subagent transcripts that sits beside the session file was removed together with that file, as in the TypeScript SDK, and the function responsible is `delete_session()`. For developers who wanted to read what the subagents spawned in a session had done, that release supplied two transcript helpers, named `list_subagents()` and `get_subagent_messages()`.